**`/contact_center/outbound_campaign/contact_lists` in the Zoom Contact Center API**

The `contact_lists` path holds campaign contact lists and accepts three methods: GET lists them, POST creates one, and PATCH batch updates them. Adding `{contactListId}` narrows a request to one list, which can be retrieved with GET, updated with PATCH or removed with DELETE. These endpoints sit under the Campaigns tag in the partner-built Zoom plugin's reference (anthropics/knowledge-work-plugins).

```
GET    /contact_center/outbound_campaign/contact_lists                   listCampaignContactLists
POST   /contact_center/outbound_campaign/contact_lists                   createCampaignContactList
PATCH  /contact_center/outbound_campaign/contact_lists                   Batchupdatecampaigncontactlists
GET    /contact_center/outbound_campaign/contact_lists/{contactListId}   getCampaignContactList
PATCH  /contact_center/outbound_campaign/contact_lists/{contactListId}   updateCampaignContactList
DELETE /contact_center/outbound_campaign/contact_lists/{contactListId}   deleteCampaignContactList
```